Requests from Claude Tag sessions in a self-hosted environment can be signed, or given tokens, by a self-hosted Agent Proxy acting as itself on AWS or Google Cloud. The underlying credentials aren't passed to Anthropic unless they show up in a response the session receives. That happens if a service echoes a token back or if a call made under the identity returns credentials. This credential source is known as the proxy's own cloud identity.